Stock counts at a bicycle repair chain come from an assistant on `claude-sonnet-5-5` that calls the developer's own parts lookup tool. After long answers began continuing across requests, some lookups were never run, and a half-written tool call appeared in the logs.

The assistant uses Resumable Messages (beta, header `resumption-2026-10-08`), which defines special-case rules for the SDK and for tools.

At `stop_reason` `tool_use`, add the response's `content` to the turn's `assistant` message, and account for earlier responses, which can have tool calls too. At `refusal` or `schema_enforcement_failed`, don't run the response's tool calls.

The SDK's streaming helpers move an unfinished block from `content` to `incomplete_content`, where a cut-off call has the type `incomplete_tool_use`. A raw stream doesn't fill that list. Its items are informational and must not be sent back in `messages`.

Amazon Bedrock support excludes AWS GovCloud, and bedrock-runtime works through InvokeModel only.